Porting a game's shader library to a new engine takes an agent many long steps, and the graphics programmer building it on the Claude API has copied an output ceiling from an old chatbot project. She suspects that number is wrong for this job and wants a principled one.

The ceiling is `max_tokens`, a backstop that the model never sees. Choosing it takes two steps. First, she opens the Effort parameter documentation and reads the section for her target model; if it recommends a `max_tokens` value, that value applies. Otherwise the setting for agentic work is 64,000, which is also the published starting point at `xhigh` or `max` effort:

```json
{
  "max_tokens": 64000
}
```

Where a single cut-off attempt would be costly, the value can go up to the model's maximum output. Responses that large should be streamed.